After using a Claude account to sign in to another app, a beta feature, you remain logged in to that app even when you log out of Claude; log out inside the app instead. Closing your account with the app leaves your Claude account untouched, and its effects depend on the app, so ask its team. If your goal is only to keep Claude from using the app, while your app account stays and the app remains linked to your Claude details, the action to take is disconnecting the app from Claude.